**I inherited our Enterprise Frontier Safeguards setup and can't find the bucket list**

*The previous admin connected customer-owned storage, then left. I've clicked through half the Claude Console looking for something like "Buckets". What page am I missing?*

Open the Data retention page in the Claude Console at platform.claude.com/data-controls/retention. Select **Organization** at the top of the page, then look under **Storage destinations**, which is the Console's name for this list. Each customer-owned bucket used with Enterprise Frontier Safeguards (EFS, in beta) appears there with its status. The possible statuses are **Needs setup**, **Ready**, **Active**, **Failed last check**, **Draining**, and **Deleting**.